A backend developer returns from leave and finds a pull request that no teammate remembers writing. She wants to know who asked for the change and why before she reviews it. Her team tags @Claude in Slack for small fixes.

Claude Tag, the Slack integration in beta for Team and Enterprise plans, makes each action traceable in the tool where it happened. On GitHub, commits and pull requests that Claude made show the Claude GitHub App as the author, and they carry a link back to the Slack thread that started them. She checks the author of the pull request, sees the Claude GitHub App, and follows the link to read the original request and the discussion around it.

Slack works the same way: Claude's posts come from the Claude app in Slack, so in that thread she can tell Claude's messages apart from her colleagues'.